**I assumed I could have Claude offer eight font choices in one AskUserQuestion call, each labeled with a long paragraph. Is that fine?**

Neither part fits the tool. `AskUserQuestion`, which Claude uses in the Claude Agent SDK to ask clarifying questions, allows at most 4 options per question, and option labels are short strings. Eight choices in a single question exceeds the limit.

Each option also has a `description` field, and setting `previewFormat: "html"` under `toolConfig.askUserQuestion` adds a `preview` HTML fragment, which suits type specimens. If your interface needs more than a pick among four short labels, such as a multi-field form, define a custom tool whose input schema matches what your UI collects.